**Briefing for buyers: reading bid records from `supplier-quote-request`**

This note covers the supplier bid records written by the `supplier-quote-request` skill in the claude-for-manufacturing plugin, as defined by its supplier-bid contract.

**Start with `fields_missing`.** The contract names this list as the reason it exists. Its argument is that a buyer looking at three bids sees three prices, yet cannot see that one bid never gave a lead time, a minimum order or an answer on the right of access. The skill computes the list at ingest by checking each mandated field in turn rather than by noticing what stands out. The list is required on every record, and only a conforming bid has it empty. The companion field `conformance` reads either `conforming` or `off_format`.

**Check the quality position.** `quality_clause_acceptance` shows `accepted_all`, `accepted_with_exceptions` or `not_stated`, and the last never means accepted. The clauses a supplier excepted appear in `clause_exceptions` in its own words; that list may be empty only under `accepted_all`. All other exclusions and assumptions are quoted verbatim in `exceptions`.

**Do not expect a strong bid to change approval.** The `approval_status` value is taken from the candidate list of step 8. A supplier marked `not_confirmed_approved` stays so however good its bid; the other values are `approved` and `approved_single_source`.

**Sending is the buyer's job.** When `restatement_requested` is true, a request asking the supplier to restate has been drafted for the buyer. The flag does not mean it went out.

**Keep the records in-house.** The supplier bid and the selection record, which stores the buyer's decision, are both internal. Prices, other bidders' names and the ranking go to no supplier.